**Animations and interactive elements in prompts**

Animations and interactive elements are features to name outright when prompting current Claude models, a group that includes Claude 4.6 and later models and Claude Haiku 4.5. If you want them in the output, the prompt should say so. For example:

```text
Build a product page. Animate the image gallery and add an interactive size selector.
```

This request states both features directly instead of leaving Claude to infer them from the words "product page."